Out of habit, a jewelry seller named Noor ends every image request with a string of words asking for top quality. Now she is adding a necklace to a creator's casual selfie and wants it to still look like a phone picture.

For avatar edits in UGC (user-generated content) ads, the QuickDesign skill in anthropics/claude-plugins-community tells Claude to leave such words out. Its list includes "photo-realistic", "high-resolution", "8K", "high definition", "studio quality", "professional photography", "sharp focus", "perfect lighting" and "magazine cover quality". The skill's avatar reference says `nano-banana-2` already tends to sharpen, relight and smooth an image when it regenerates, which removes the authenticity.

The prompt should anchor the selfie's own look instead, with `@Image1` naming the selfie:

```
Match the lighting, grain, and casual phone-selfie quality of @Image1 exactly
```

```
Preserve the existing photographic quality and color cast of @Image1
```